A Claude Code turn on a Fable model can stop with its request unsent and the model selection unchanged, and the usage-credits question then comes back the next time you send a message on Fable. One possible cause is submitting a message while that mid-session consent prompt was still showing. The other is leaving it unanswered in a background, split-pane teammate, Remote Control, or Agent SDK application session until its deadline ran out. That deadline is `dialogExpiry`, which defaults to five minutes.